**Approving a plan without a prompt, or reading it afterward, in Claude Code**

Letting a plan through without asking the user takes two things from a Claude Code `PreToolUse` hook: an `"allow"` value in `permissionDecision`, and an `updatedInput` that echoes back the tool input the hook was given. Inspecting the plan once the tool has run is a job for a `PostToolUse` hook instead. There the text sits in `tool_response.plan`, while the location is `tool_response.filePath`, a different name from the `planFilePath` input field. Both hooks act on the `ExitPlanMode` tool.